**Q: One of my Binder Gauntlet steps died on Slurm. How do I see what happened?**

Two Slurm commands give a job's status and the reason for a failure in Route B of Anthropic's Binder Gauntlet plugin, where each GPU step of the binder design loop runs as a batch job:

```bash
squeue -u $USER
sacct -j <id> --format=State,Elapsed,MaxRSS
```

The first takes your username from `$USER`. In the second, replace `<id>` with the job's id, and the format option asks for its `State`, `Elapsed` and `MaxRSS` fields. The step's log is also close by, because each batch script that the Claude Code session writes under `jobs/` puts its log beside itself.